Fifteen seconds should be enough to judge a delegated task's output as right, wrong or 70% there, which requires being familiar with the shape of that output. In such tasks the person keeps the two ends, deciding what they want and later deciding whether the result is right. The middle steps, namely extract, compile, reconcile and reformat, go to Claude Cowork. This advice comes from Austin Lau, Anthropic's growth marketing lead.